**Calling Update External Key with curl**

Update External Key is called on the Claude API at `api.anthropic.com`, with the key's ID in the path and the API key sent as a bearer token. The `-d` option carries the JSON body; the fields to change go there, and fields left out stay unchanged. The command below sends an empty object.

```bash
curl https://api.anthropic.com/v1/organizations/external_keys/$EXTERNAL_KEY_ID \
    -H 'Content-Type: application/json' \
    -H 'anthropic-version: 2026-10-21' \
    -H "Authorization: Bearer $ANTHROPIC_API_KEY" \
    -d '{}'
```